**One small MCP server among a dozen skills, plus a hook. Does the majority decide the classification?**

No, nothing is weighed or counted. The Plugins API for Claude Enterprise gives every plugin version a `reach` value describing how far it extends on members' machines and beyond. Declaring an MCP server, a CLI, or something that counts as one makes that value `remote`, and the rest of the plugin has no say. Your hook would earn `privileged` on a version that wasn't `remote`, but here the MCP server settles it.

An unreadable file doesn't alter the outcome either. If the server failed to read one of those skills' `SKILL.md` files or a command file, a version with a declared MCP server or CLI is still `remote`.